# Decision Guide: Diagnosing the Zoom Meeting SDK for Web

This guide follows the advice of the zoom-meeting-sdk-web skill, which belongs to the partner-built Zoom plugin in anthropics/knowledge-work-plugins. Start from the symptom. Client View is the SDK's full-page mode and Component View is its embeddable mode.

**Does the join fail with a signature error?** Verify how the signature is generated, and check the format of `sdkKey`.

**Could the password field be misspelled?** The correct name depends on the view. Write `passWord`, with a capital W, in Client View, and `password` in Component View.

**Are callbacks never firing?** Confirm that `inMeetingServiceListener` is called after init has succeeded.

**Is HD video missing?** Turn on the SharedArrayBuffer headers, `Cross-Origin-Opener-Policy: same-origin` and `Cross-Origin-Embedder-Policy: require-corp`, and check whether the browser supports the feature.

**Is the virtual background not working?** Look at the platform first. The skill's browser matrix shows no support on Safari, iOS or Android, and support on Chrome, Firefox and Edge. For a failing background, its troubleshooting table gives the requirement as SharedArrayBuffer together with Chrome or Edge.

**Does screen sharing fail?** On iOS and Android, sending a screen share is unsupported. Chrome, Firefox and Edge support it. Safari supports it from version 17, and Client View on Safari needs Safari 17+ with macOS 14+.

**Is gallery view absent on Safari?** Gallery view is listed as working on Chrome, Firefox, Safari, Edge, iOS and Android, but on Safari it calls for version 17+ on macOS Sonoma.

The plugin keeps a longer list of diagnostics in `troubleshooting/common-issues.md`.